**Why does `int()` crash on a Claude Enterprise spend value like "41280.125"?**

*I figured cents would always be whole numbers.*

`period_to_date_spend` in the Spend Limits API may have a fractional part, as in `"41280.125"` or `"31402.5"`. All monetary values are strings counted in the minor unit of your organization's billing currency, which means cents when `"currency"` is `"USD"`. An `amount` of `"50000"` is therefore $500.00.

Parse the string as a decimal and divide by 100 to display dollars. Avoid binary floating-point for large values. In Python:

```python
from decimal import Decimal

print(Decimal("50000") / 100)      # 500
print(Decimal("41280.125") / 100)  # 412.80125
```